Amazon Bedrock offers Claude Opus 4.6 on its `bedrock-runtime` endpoint, which is called through either the InvokeModel API or the Converse API. Models there have Bedrock-style model IDs, and the one for Claude Opus 4.6 is:

```
global.anthropic.claude-opus-4-6-v1
```

This differs from `claude-opus-4-6`, the shorter ID that the Claude API uses for the same model.